Priya builds a talk-show app that runs inside Zoom meetings, and two of her testers use laptops with high-resolution Retina screens. She wants to know how the positions and sizes of video tiles should be calculated for those displays.

The Zoom plugin in Anthropic's knowledge-work-plugins repository covers this in its example for immersive mode, the Zoom Apps SDK Layers API view that replaces the gallery with a custom layout. For Retina or HiDPI displays, it says to multiply coordinates by `window.devicePixelRatio`:

```javascript
const dpr = window.devicePixelRatio || 1;

await zoomSdk.drawParticipant({
  participantUUID: uuid,
  x: 100 * dpr,
  y: 100 * dpr,
  width: 640 * dpr,
  height: 480 * dpr,
  zIndex: 1
});
```

The `|| 1` supplies a fallback when the browser gives no ratio. All four position and size values are scaled, while `zIndex`, the stacking order, is passed as it is.